Customers of a bike repair shop tend to text in bursts: "Hi," then "my chain slips," then "only in high gear." Helga, who wired the shop's texting line to Claude, wrote a helper that glues these bursts together before each call and wonders whether she needs it.

The beta Claude Messages API already does that merging. Claude models are trained on alternating `user` and `assistant` turns, and consecutive `user` turns or consecutive `assistant` turns in a `POST /v1/messages` request are combined into a single turn.

```json
[
  {"role": "user", "content": "Hi"},
  {"role": "user", "content": "My chain slips"},
  {"role": "user", "content": "Only in high gear"}
]
```

These three entries in `messages` become one `user` turn, and the model then generates the next message. Helga can send each text as its own entry.